Aiko maintains an old codebase and wants an agent that explores it without editing anything, yet still checks with her when the analysis could go several ways.

The Claude Agent SDK covers both needs with two options. The `tools` array restricts Claude to `Read`, `Glob` and `Grep`, plus `AskUserQuestion`, the tool that Claude calls to ask clarifying questions. The `can_use_tool` callback, a function that Aiko writes, receives those questions. In Python:

```python
async for message in query(
    prompt="Analyze this codebase",
    options=ClaudeAgentOptions(
        tools=["Read", "Glob", "Grep", "AskUserQuestion"],
        can_use_tool=can_use_tool,
    ),
):
    print(message)
```

If she ports the agent to TypeScript, the equivalent options are `tools: ["Read", "Glob", "Grep", "AskUserQuestion"]` and `canUseTool`. Leaving `AskUserQuestion` out of a `tools` array means Claude won't be able to ask clarifying questions, so the fourth entry matters as much as the first three.